SEP-2148, "MCP Contributor Ladder" (created 2026-01-15), addresses organizational diversity and scalability in the Model Context Protocol (MCP) project. With multiple organizations contributing, it states that the project needs mechanisms to prevent organizational capture while welcoming participation from outside Anthropic. On scalability, it notes that Core Maintainer bandwidth is limited. Delegating authority to Maintainers and to Working Group and Interest Group Leads, through clear scope definitions, is what enables the project to scale.